Halfway through wiring up a Windows meeting client, a contractor named Oluwaseun already has his meeting service in place but cannot find the object that manages spoken text on screen. He wonders where it comes from.

In the Zoom Meeting SDK for Windows, it comes from the meeting service. Calling `GetMeetingClosedCaptionController()` on `IMeetingService` returns an `IClosedCaptionController`, the interface through which the SDK provides manual closed captions and live transcription. The Windows captions guide in the Zoom plugin, a partner-built Claude plugin in Anthropic's knowledge-work-plugins repository, draws the relationship like this:

```
IMeetingService
    └── GetMeetingClosedCaptionController() → IClosedCaptionController
```

Oluwaseun makes that call on his `IMeetingService` and keeps the returned controller. Methods such as `SetEvent`, `EnableCaptions` and `StartLiveTranscription` belong to the controller, so he needs it before he can use any of them.